**Applying on-disk plugin edits to a live Claude Code session**

Suppose a Claude Code session is open and you have just changed a plugin's files in your editor. The running session can take in those edits through `/reload-plugins`, which responds with one line beginning `Reloaded:` and showing counts. Two follow-ups tell you whether a skill made it in. One is invoking the skill by its prefixed command, `/plugin-name:skill`. The other is opening `/plugin` and finding the plugin under **Installed**.